`retry-after` is the response header that tells a Claude Tag API client how many seconds to wait after a `429`. Once that time has passed, resend the request. The procedure applies to any `429`, including one that doesn't stem from the organization's own budgets: Slack's rate limits can also cause a channel setup request to return `429`. The Claude Tag API is in beta and restricted to Claude Enterprise organizations.